A developer building a code review service wants one large review split into smaller investigations, one for authentication and one for database access, each able to run commands and each reasoning as carefully as the main agent.

The Python example for building an orchestration mode on the Claude API handles this with `run_subagent`. An orchestration mode is a session-level switch, built by the application, under which the main agent fans work out through a custom `Workflow` tool. Every subtask passed to that tool becomes a small nested agent loop holding two tools: bash, defined as `{"type": "bash_20250124", "name": "bash"}`, and the custom `report_findings` tool for handing back results.

Subagents match the main loop's effort level because their requests pass the same constant:

```python
EFFORT = "xhigh"
output_config = {"effort": EFFORT}  # passed on every subagent request
```

Setting effort at the top level of a request needs no beta header.